**One warning, two deployments: both our Helm and Docker Compose MCP tunnel installs (Claude Enterprise) show `connection from a non-loopback address` in the proxy log. Same meaning?**

The meaning depends on the deployment. Docker Compose logs this warning for each request, and it is expected as long as `peer_addr` is the address of the `tunnel-client` container, so compare those two addresses.

The Helm install needs attention, because there the warning means that something other than the pod's own tunnel client connected to the proxy. Check that `networkPolicy.ingress.enabled` is `true`, and check that your cluster's network plugin enforces NetworkPolicy. If you edit the setting, apply the change afterward.